**Which `Write` and `Glob` rules to keep when cleaning up Claude Code permissions**

After seeing the Claude Code warning "is not matched by file permission checks", you might wonder whether every rule mentioning `Write` or `Glob` needs rewriting. The warning targets only rules that carry a path in parentheses. An entry made of the tool name by itself is matched at the tool level, raises no warning, and needs no change. Such entries, `Write` or `Glob` with nothing after them, are called bare tool-name rules.